**Manage site permissions** is the option that opens a Team or Enterprise organization's site allowlist and blocklist for editing. Those lists apply to both Claude in Chrome and the built-in browser of Claude Desktop. The option sits under **Browser access** in **Organization settings > Capabilities**. Not every layout shows **Browser access**; in that case the admin finds the two lists under **Site permissions** in **Organization settings > Claude in Chrome**.